**How the API checks thinking across a model change**

Thinking in an assistant turn may come from before and after a switch of models, and the Claude API validates it using the position of the marker at that switch. Deleting the marker, or shifting it to the start or end of the turn, leads to a rejected request whenever thinking from both sides is included. Conversation storage should therefore preserve block order. The marker is the `fallback` block of server-side fallback (beta), and it goes back in the spot where it arrived.